**Worked example: a WACC calculation under the dcf-model skill**

The weighted average cost of capital (WACC) is the discount rate in a discounted cash flow model. This example applies the method of the dcf-model skill, from the model-builder plugin in Anthropic's financial-services repository, to a hypothetical company with illustrative numbers.

*Cost of equity.* The skill uses the Capital Asset Pricing Model (CAPM): Cost of Equity = Risk-Free Rate + Beta × Equity Risk Premium. The risk-free rate is the current 10-year Treasury yield, beta is the 5-year monthly stock beta versus a market index, and the premium is 5.0-6.0%, which the skill calls the market standard. Assuming 4.0%, 1.2 and 5.5%, the result is 4.0% + 1.2 × 5.5% = 10.6%.

*Cost of debt.* The pre-tax figure comes from the credit rating if available, the current yield on the company's bonds, or interest expense divided by total debt. With a 6.0% bond yield and a 25% tax rate, Pre-Tax Cost of Debt × (1 - Tax Rate) gives 4.5% after tax.

*Weights.* A $40 stock price times 200 million shares outstanding gives a market cap of $8,000 million. Total debt of $2,500 million minus $500 million of cash and equivalents leaves net debt of $2,000 million. Enterprise value, market cap plus net debt, is $10,000 million. Dividing each piece by enterprise value gives an equity weight of 80% and a debt weight of 20%.

*Result.* WACC = (10.6% × 80%) + (4.5% × 20%) = 9.38%.

The skill's typical ranges are 7-9% for large-cap stable companies, 9-12% for growth companies and 12-15% for high-growth or high-risk companies, so 9.38% falls in the growth band.